**Worked example: rolling out Exa search in Claude Desktop on third-party (3P)**

An administrator uses the Anthropic API as the inference provider and wants Exa as the search backend. Some devices run Claude Desktop versions older than 19.9903.0, and the configuration sets `mcpPersistentAlwaysAllowEnabled` to `false`.

**Which option?** Provider-native search would use the provider's backend. Gateway-side search suits a custom gateway that is already running, and a remote search MCP suits an existing search MCP server or Amazon Bedrock AgentCore. The company has none of these. Built-in search, configured in `managedMcpServers`, works on any provider and lets the administrator choose Brave, Tavily, Exa or an own server, so it is the match.

**Which key?** The entry's `headersHelper`, the executable that prints the auth header, could return one shared Exa key. That key would sit on every device and a local user could extract it. The administrator creates it in an Exa team kept for Claude Desktop alone, which confines the exposure to billing abuse on that key. A regulated environment would add spend caps and scheduled rotation, or have the helper fetch a per-user key, since Exa and Tavily support per-user or per-team keys.

**Will users see prompts?** With no `toolPolicy`, they would. Devices older than 19.9903.0 prompt for each search. On current devices, standing approvals being off makes the app ask outside Auto mode, after which the user can allow searches for the rest of the task. A user who selects **Needs approval** on the server page's **Permissions** tab (**Plugins > Your plugins > Show all**) is also asked outside Auto mode. One line in the entry removes all three prompts:

```json
"toolPolicy": { "web_search": "allow" }
```